A script behind a real-estate listing generator started failing, and its developer can't see what was actually sent to the Claude API. The `ant` CLI has global flags for this kind of troubleshooting. `--debug` prints the full HTTP request and response to stderr. `--base-url` overrides the API base URL, for cases where requests should go to a different address.

Error responses get their own display controls. `--format-error` works like `--format`, which chooses the output format, and `--transform-error` works like `--transform`, which filters or reshapes output with a GJSON path expression. Both apply to error responses.

```bash
ant models retrieve --model-id claude-opus-5-6 --debug --format-error yaml
```

This command shows the HTTP exchange on stderr, and if the API returns an error, that error is formatted as YAML.